**What is the "standard" Claude Code plugin example meant to demonstrate?**

The plugin-structure skill in Anthropic's plugin-dev plugin lists five key points for its standard example, a plugin named `code-quality`. The first is a complete manifest, meaning the `plugin.json` file carries all recommended metadata fields. Second, the plugin has multiple components: commands, agents, skills and hooks. Third come rich skills, which include references and examples for detailed information. Automation is the fourth point, with hooks that enforce standards automatically. The fifth is integration, in that the components work together cohesively.